A strategy analyst at a mid-sized logistics firm has a board update due and wants PowerPoint slides that look like the work of a consulting team, without drawing every layout from a blank page. She already uses Claude and wonders whether an add-on exists for this kind of job.

The Claude marketplace has a plugin called Slideworks that addresses it. Its listing says the plugin builds consulting-grade PowerPoint decks from Slideworks' curated library, so the slides start from material that Slideworks has selected. To get it, she opens the Slideworks page at claude.com/marketplace/plugins/slideworks and selects "Add to Claude," which opens in a new tab. The phrase "consulting-grade" is the listing's own description of the decks.